**Why an automatic retry loop can keep an upgrade from finishing**

A music-licensing startup wraps its Kubernetes deploy in a script that reruns the upgrade whenever it times out. With years of data in the database, the upgrade never seems to complete.

For self-hosted Claude Managed Agents, blind retries work against you. The migration's Job, which changes the database schema before servers start, keeps running after Helm times out, and each new `helm upgrade` restarts any unfinished index build.

When `helm upgrade` hangs or times out, read the logs, then check the Job in the same terminal:

```bash
server=$(kubectl -n cma-server get deployment -l anthropic.com/role=server -o jsonpath='{.items[*].metadata.name}')
kubectl -n cma-server logs job/$server-migrate
kubectl -n cma-server get job $server-migrate
```

A log with no problem in it suggests that a large database might only need more time. Wait until the Job finishes, and run `helm upgrade` again after that.